The **Compliance** step of a plugin submission to Anthropic's directory has two parts. The developer checks that the contact email is an address where Anthropic can reach them about the submission, and then selects all four acknowledgements. In the developer portal at claude.ai/directory/manage, this step comes after **Data handling** and before **Review and submit**.